Tapping a player in a football coaching app is supposed to open that player's stats, using positions that Claude finds in a match photo. On small thumbnails the tap targets sit exactly on the players. On large stadium photos they all bunch toward the upper left.

The Claude API returns pixel coordinates, whether bounding boxes, click points or UI elements, as positions in the image that Claude processes. That image is the upload after any resize, and its origin is the top left corner. The thumbnails fall within the model's image limits, so they are not resized and the numbers apply directly. The stadium photos exceed the limits and are downscaled first, so the numbers describe the smaller copy. The app has to convert those coordinates back to the original size before placing its tap targets.